Unpaid Intern comes with guided setup, according to the plugin's Claude marketplace listing. The same listing says it "works with as much or as little as your company allows, from fully connected to chat only." The level of access is therefore set by what the user's company permits, and the plugin is described as working at either end of that range.